**Coming from zero-based arrays: do line numbers in a memory file view start at 0, and how are they padded?**

They start at 1. For a file, the `view` command of Claude's memory tool should return a header naming the path, then the numbered lines. Each number is right-aligned in a field 6 characters wide, padded with spaces, with a tab separating it from the content:

```text
Here's the content of /memories/todo.txt with line numbers:
     1	Draft the release notes
     2	Update the changelog
```

Add one guard to your handler. When a file has more than 999,999 lines, return this error in place of the content: `File {path} exceeds maximum line limit of 999,999 lines.` These strings are the recommended ones, and your application may use others if it needs to.